Developers who want Claude to generate documents, analyze data or automate business tasks through the Skills feature can find worked guidance from Anthropic on GitHub. That guidance covers the skills already built into Claude, which produce Excel, PowerPoint and PDF output, as well as the construction of custom skills when a workflow is specialized. It lives in the anthropics/claude-cookbooks repository, under the `skills/` folder, and is titled the Claude Skills Cookbook.